**Would the user expect Claude to trust this file?**

Ask that question before adding a file to a Claude API request on a model with preserved thinking, for example Claude Fable 5.1 or Claude Opus 5.6. When the answer is no, the file has exactly one permitted location. It doesn't belong in the system prompt or in ordinary message text. Deliver it inside a `tool_result` block.